**Our proxy checks a bearer token, and Claude needs the key behind it. PHP v1 options?**

*I used to pass both to the constructor and it worked fine.*

The constructor route is closed: in the Anthropic PHP SDK release for Claude API version `2026-10-21`, giving `Anthropic\Client` both `apiKey` and `authToken` throws `\InvalidArgumentException`. You can still get both values onto the outgoing request by splitting them up:

- Pass the gateway's token as `authToken`, the client's only credential.
- Add the API key as an `X-Api-Key` header in a middleware.

```php
$client = new Client(authToken: $token);
```

One change belongs on the gateway side. It has to strip its `Authorization` header before forwarding the request, because the Claude API expects one credential for each request.